**`default_config.enabled` works on both toolset types**

`default_config.enabled` (`defaultConfig.enabled` in Java and PHP, `DefaultConfig.Enabled` in C# and Go) is the switch that turns a Claude Managed Agents (beta) toolset from all-on to opt-in. Left alone, `agent_toolset_20260401` enables its eight built-in tools and an MCP toolset enables each tool the server exposes. Set it to `false` and list the needed tools by name, as in this Python entry:

```python
{
    "type": "agent_toolset_20260401",
    "default_config": {"enabled": False},
    "configs": [{"name": "read", "enabled": True}],
}
```

On an MCP toolset, the same setting keeps tools that the server adds later turned off. MCP servers the agent never uses should be removed.